A data engineer evaluating the Claude Agent SDK for Python has cloned the code and wants to read three things: how a back-and-forth session works, how a single request is sent, and where the types are declared. The CLAUDE.md file of the anthropics/claude-agent-sdk-python repository maps the layout. The main package is `src/claude_agent_sdk/`, and each of her questions has its own file there:

- `client.py` holds ClaudeSDKClient, which is for interactive sessions.
- `query.py` holds the one-shot query function.
- `types.py` holds the type definitions.

For the conversational case she opens `src/claude_agent_sdk/client.py`. For the single request she opens `src/claude_agent_sdk/query.py`, which the repository's README also points to when it describes `query()` as an async function for querying Claude Code that returns an `AsyncIterator` of response messages. The type definitions are in `src/claude_agent_sdk/types.py`.